**List organizations and key coverage**

List organizations, served at `/v1/compliance/organizations` in the Claude Compliance API, reports each organization covered by the Compliance Access Key that made the call. Records are sorted by `created_at` ascending, so the oldest organization comes first. Coverage follows the organization tree: a key that covers the parent organization returns data from every linked organization underneath it, which means a single key reaches the entire tree.